**Threat Model: Secrets and Agent Memory**

*System.* An agent on Claude Managed Agents with a memory store attached. Memory stores (public beta) are collections of text files that persist across sessions.

*How data gets in.* A store listed in a session's `resources[]` is mounted in the container as a directory, and a system-prompt note announces it. The agent reads and writes there with the same file tools it uses elsewhere, so on a writable store, saving text to memory is simply a file write.

*Threat.* A credential, API key or token lands in one of those files. Memories are returned verbatim into future contexts, which means one write exposes the value to every later session that mounts the store.

*Where copies live.* Each mutation creates an immutable memory version (`memver_...`) whose `operation` is `created`, `modified` or `deleted`. This history provides an audit trail and point-in-time rollback. It also means the secret exists in snapshots as well as in the current file.

*Prevention.* Keep secrets out of memory altogether and deliver them as vault `environment_variable` credentials.

*Response.* If a secret has already been written, take both of these steps:

1. Delete the memory.
2. Redact the versions that contain the secret.

*Archived stores.* An archived store does not obstruct the response. The API still lets you read its memories to find the leak, delete them, redact earlier versions, and delete the store itself.